At month end, a controller opens five workbooks in Excel and gives Claude a task in each one, hoping to finish faster. Instead the waits get longer, errors appear, and Excel stalls.

Workbooks opened in the same instance of Excel share one Excel process. Each workbook has its own Claude for M365 pane, but every pane sends its commands to that same process. Office queues the command batches it receives, up to 50 at a time, and more batches cause errors. When the computer is short of CPU or memory, the wait grows, and Excel can stall or crash.

She should close the files she is not working in and, for large files, use Claude for M365 in one file at a time.